`sources.enabled.slack_parent_channel` and `sources.enabled.slack_workspace` are two settings levels in the `anthropic_beta_claude_tag_slack_channel` data source of the Anthropic Terraform provider, which is in public beta. They describe where a Claude Tag channel's `enabled` value, whether Claude is on, can come from. The first carries `slack_channel_id`, the parent channel's identifier, starting with `slch_`. The second carries `slack_workspace_id`, the workspace's identifier, starting with `slws_`.

```text
sources.enabled.slack_parent_channel.slack_channel_id
sources.enabled.slack_workspace.slack_workspace_id
```